An analyst at an online tutoring service compares two numbers: requests sent to a Claude workspace yesterday, and entries from Anthropic in the audit log of the company's encryption key. The counts don't match, and she worries that the key isn't working.

A mismatch is expected with Enterprise Frontier Safeguards (EFS), in beta on Claude Platform. A customer-managed key is one that the company creates in its own key management service and registers with Anthropic. After it takes effect, its audit log shows calls from Anthropic, but not one call per request.

Timing matters too: on a workspace that already serves traffic, the key can take up to a day to take effect after saving. The useful check is who is calling. Every call from outside her team should come from the identity named on the setup page for the key's service.